**Q: Concrete examples of what the freee plugin for Claude handles, product by product?**

The freee plugin's listing in the Claude marketplace gives one example use for each of five freee products. In freee Accounting, the example is generating financial reports. For freee HR, it is calculating complex payroll allowances. With freee Invoicing, you can import spreadsheet-based estimates. Computing client margins is the example for freee Sales, and logging work hours is the one for freee Project Management. The listing says all five are done by describing what you need to Claude. They illustrate the plugin's broader stated purpose, which is to draft, register and analyze data across freee products through natural conversation.